Instead of waking up on webhooks, Gareth wants a process on his own server that keeps picking up managed-agent sessions from a self-hosted environment's queue.

In the Anthropic Python SDK, `client.beta.environments.work.worker(...)` composes the whole loop: poll, set up the workdir and download the session agent's skills, run the tools while heartbeating the work-item lease, force-stop on exit, and loop. `.run()` is the long-lived form:

```python
import asyncio, os
from anthropic import AsyncAnthropic

environment_key = os.environ["ANTHROPIC_ENVIRONMENT_KEY"]

async def main() -> None:
    async with AsyncAnthropic(auth_token=environment_key) as client:
        await client.beta.environments.work.worker(
            environment_id=os.environ["ANTHROPIC_ENVIRONMENT_ID"],
            environment_key=environment_key,
            workdir="/workspace",
        ).run()

asyncio.run(main())
```

The other form, `.handle_item()`, works per item. It reads the `ANTHROPIC_*` env vars and services the one work item something else already claimed. `sandbox_runner.py` in the claude-quickstarts Modal demo uses that form.